Priyanka runs a yoga studio and pays for ads on a platform other than TikTok. She wants to know whether Claude can look at how those ads perform. The `ad-manager` skill in Anthropic's Small Business plugin connects natively to only one ad platform, TikTok Ads, but she has two routes.

The first is a connection through Zapier, set up with the plugin's `build-connector` skill, which checks the connector directory and then connects through Zapier. Once that link exists, the platform joins `ad-manager` with the same approval gates as other connectors.

The second needs no setup: she exports her ad performance as CSV files and gives them to the skill. The plugin's connector map calls this fallback "the common path today." Canva is an optional connector for `ad-manager` on top of either route.